A freelance developer adds Zoom's chat assistant to a dental clinic's booking site. His first line of code that talks to it fails, and the browser console says the object he is calling does not exist.

That object is `window.zoomCampaignSdk`, and the Zoom plugin for Claude, a partner-built plugin in Anthropic's knowledge-work-plugins repository, treats its being undefined as a common issue. The web troubleshooting guide in the plugin's virtual-agent skill gives two checks. First, confirm that the script URL is reachable and not blocked. Second, confirm that initialization completed before any method calls are made.

The checks separate a loading problem from an ordering problem. He begins by verifying that the script loads at all on the clinic's page. If it does, he looks at when his code runs and moves any early method call so that it happens after initialization has finished.